`https://agents.example.com` is an example of a valid issuer URL for agent identity, the self-hosted Claude Managed Agents feature that signs tokens naming each agent. The issuer URL is the address where you publish public keys, and receivers (the MCP servers or gateways that check tokens) fetch the keys from it. It uses `https://`, has no path and no trailing slash, and sits on a hostname that you can keep. A static web host is enough. Your Managed Agents server's address is the wrong choice, since that server doesn't serve the keys at the paths receivers fetch.